Claude Tag's on-call workflow puts rollbacks behind an approval. Claude proposes a fix in the alert's thread and runs a rollback only after the on-call engineer approves it there. Once approved, Claude runs the runbook's rollback step through the channel's deploy connection and confirms the recovery. Whether Claude can run the step itself depends on the access and permissions the admin gives it in that connection; otherwise it writes the step out for a person to run.